**Q: Multi-turn Text Completions prompt with a preamble on top. How does it map onto the Messages API in the `anthropic` Python SDK?**

Split the string at its turn markers. Instruction text ahead of the first `HUMAN_PROMPT` goes into `system=`, each `HUMAN_PROMPT` turn becomes a `user` message, and each `AI_PROMPT` turn becomes an `assistant` message, in the same alternating order.

```python
# 0.x prompt string
prompt = f"Be brief.{HUMAN_PROMPT} Name a color.{AI_PROMPT} Green.{HUMAN_PROMPT} One more.{AI_PROMPT}"

# 1.x
message = client.messages.create(
    model="claude-opus-5-6",
    max_tokens=256,
    system="Be brief.",
    messages=[
        {"role": "user", "content": "Name a color."},
        {"role": "assistant", "content": "Green."},
        {"role": "user", "content": "One more."},
    ],
)
```

Version 1.x removed both constants and `client.completions.create()`, so this port is required when upgrading from 0.x.